Platform engineer Callum wants his own script to react whenever one of Claude's background jobs gets stuck on a question or wraps up. He expects to configure a whole second alert system for it.

No separate system is involved. Notifications from Claude Code's agent view (the research preview screen opened with `claude agents`) use the same `preferredNotifChannel` setting as the rest of Claude Code, so the channel Callum already chose applies.

They also fire the `Notification` hook, with one of two types:

- `agent_needs_input`
- `agent_completed`

Callum can connect his script to the `Notification` hook and have it respond to those two types. These notifications cover local background sessions and are sent while agent view is open. Scheduled sessions, such as `/loop` sessions, notify only when they need input.